**Anything on AWS needs the `anthropic.` prefix, doesn't it?**

*We're setting up Claude Platform on AWS, and I typed `anthropic.claude-opus-5-5` out of habit.*

Remove the prefix. Claude Platform on AWS identifies Claude Opus 5.5 by the plain ID, and only the two Amazon Bedrock options add something in front of it:

| Platform | Model ID |
| --- | --- |
| Claude Platform on AWS | `claude-opus-5-5` |
| Amazon Bedrock | `anthropic.claude-opus-5-5` |
| Amazon Bedrock (bedrock-runtime) | `global.anthropic.claude-opus-5-5` |

The plain `claude-opus-5-5` is also the ID on the Claude API, on Microsoft Foundry, and on Claude Models on Google Cloud, whether Google managed or Anthropic managed. So the rule is tied to Bedrock, not to AWS as a whole.